**Q: Can I get Claude through Google Cloud with Anthropic running it, or is that still on the way?**

You can get it. Anthropic announced in its changelog that Claude Models on Google Cloud (Anthropic managed) had become available. The entry, titled "Claude Models on Google Cloud is now available," was filed under the Engineering department and the API account type. Anthropic described the offering as the Claude API, operated by Anthropic, with Google Cloud IAM for access and Google Cloud Marketplace for billing. Look for the full name, including the words "Anthropic managed," which indicate that Anthropic runs the service.